A language-tutoring app written in Go already traces its Claude calls. The team has agreed on which content setting those traces should use, and one developer has been searching the exporter code for somewhere to put it.

The setting belongs on the Claude client. The Anthropic Go SDK's OpenTelemetry tracing has a traces content mode, chosen with the client option `option.WithOpenTelemetryTracesContentMode(...)`. The option takes a mode constant, such as `option.OpenTelemetryContentModeContent`, and goes into `anthropic.NewClient` alongside other options:

```go
client := anthropic.NewClient(
    option.WithTracerProvider(provider),
    option.WithOpenTelemetryTracesContentMode(option.OpenTelemetryContentModeContent),
)
```

`provider` here is the app's OpenTelemetry tracer provider, the object that creates spans (timed records of operations). The two names are easy to confuse when typing: the option function includes the word `Traces`, while the constant `OpenTelemetryContentModeContent` does not.